# Approving Claude Code tool calls from another device

A channel is an MCP server that Claude Code spawns as a subprocess and that pushes outside events into a session. Channels are in research preview, and Team and Enterprise organizations must explicitly enable them. A two-way channel, such as a chat bridge, can also opt in to permission relay.

Ordinarily, when Claude calls a tool that needs approval, a dialog opens in the local terminal and the session waits. With relay, the channel receives that same prompt in parallel and forwards it to another device, such as a phone. Both prompts stay live. Claude Code applies whichever answer arrives first and closes the other.

The loop has four steps:

1. Claude Code generates a short request ID and notifies the channel server.
2. The server forwards the prompt and the ID to the chat app.
3. The remote user replies yes or no, along with that ID.
4. The server's inbound handler parses the reply into a verdict, which Claude Code applies only if the ID matches an open request.

Throughout these steps the terminal dialog remains open. When a person at the terminal answers ahead of the remote verdict, that local answer takes effect and the pending remote request is dropped.

Relay covers tool-use approvals such as `Bash`, `Write`, and `Edit`. Project trust dialogs and MCP server consent dialogs are never relayed and appear only in the local terminal.

Several conditions gate the feature. The server must declare the permission capability, and you must opt it in with `--channels` or the development flag. From Claude Code v2.1.234 onward, permission requests go only to servers that Claude Code registered as channels for the session, which places relay behind the same session opt-in and organization controls as message delivery.